Over the past year, Grace's media company has gathered a registry login, a staging login, and several others into one group in its Claude organization. Claude needs only the registry login to test pull request fixes, and Grace doesn't want to hand over the rest.

The group is a Claude Tag bundle, and the fixes come from PR Steward, which pushes commits to address review feedback. Turning on the **PR Steward** switch for a bundle covers every credential in it, for every pull request that PR Steward works on in the organization.

When a bundle holds more than PR Steward needs, the answer is a new bundle. Grace creates one containing the registry login alone and turns on PR Steward for that one. This matters because PR Steward works unattended and reads pull request text from other people, which could steer how it uses a credential.